A restaurant owner's reservation system shows a reminder text as delivered, yet the guest says nothing arrived. The contractor who built the system finds that her code marked the text as delivered as soon as it was accepted for sending.

That case is the one covered by `telnyx-messaging`, a skill in the Telnyx AI plugin listed in the Claude marketplace. The skill is an offline Telnyx diagnostic, and its subject is SMS and MMS delivery evidence. The plugin's listing states the scenario in one sentence: "The application counted an accepted message as delivered."

The contractor's problem lies in that gap between a message being accepted and a message being delivered, so `telnyx-messaging` is the guide to turn to. She adds the Telnyx AI plugin with "Add to Claude" on its listing and uses the skill to troubleshoot the delivery evidence for the reminder.